**Matching a Zoom skill problem to a type of contribution**

When a code example for a Zoom integration is wrong, a scenario is missing or the information is out of date, the matching contribution is to report an issue. A typo, an unclear explanation, an absent code example or a newly released SDK version calls for improving the documentation. Work that brings a new use case, platform or integration pattern counts as adding a new skill. This three-way grouping comes from CONTRIBUTING.md for the Zoom Developer Platform Agent Skills, in the partner-built Zoom plugin of anthropics/knowledge-work-plugins.